**My Claude Code plugin needs to talk to an outside service. What does the plugin-dev create-plugin flow set up for that?**

External services are handled through MCP, the Model Context Protocol. Phase 5 of `/plugin-dev:create-plugin` has Claude create a `.mcp.json` configuration. That file states the server type, which is stdio for a local server and SSE for a hosted one. It also holds the command and args, written with `${CLAUDE_PLUGIN_ROOT}`, plus environment variables as needed. If the server is an LSP, Claude includes an extensionToLanguage mapping too. Required environment variables get documented in the README, and Claude provides setup instructions.